**`/recap` in Claude Code**

`/recap` generates a summary of the current Claude Code session that is one line long, and it does so on demand, at the moment you run it. Claude Code also has an automatic session recap, which appears after you have been away. The difference is the trigger: the automatic recap follows an absence, while `/recap` is something you request.